The `usage` object (`Usage` in C# and Go) of a Claude Managed Agents dream can keep changing for a few seconds after the dream is canceled. Cancellation sets the status to `canceled` immediately, but work already in flight needs a moment to wind down, and it may still update the token fields. Anyone who needs the final count should keep polling the dream until `usage` stabilizes. Dreams are research-preview jobs on the Claude API that build a reorganized memory store from an existing store and past sessions.